After wiring a real estate firm's listings server to claude.ai, an engineer notices a private key file still lying in a scratch folder. The cluster already has its copy, so what happens to this one?

The file is `ca.key`, the key of the certificate authority (CA) used in the "Your own CA" option of an MCP tunnel in Claude Enterprise. It reached Kubernetes through this command:

```bash
kubectl -n mcp-tunnel create secret generic tunnel-ca \
  --from-file=ca.crt --from-file=ca.key
```

Once the `tunnel-ca` Secret exists, the cleanup depends on where the key came from. For a newly created CA, move `ca.key` out of the directory where it was generated and into your secrets manager. For a reused CA, such as one that several clusters share, the local file is a working copy, and you delete it.